# Archiving in Claude project tags: a textbook passage

In a Claude organization, a project tag pairs a tag key (a name such as `team`) with a value (such as `Search`). Managing these tags through the Admin API is in beta, under the beta header `ce-project-tags-2026-10-09`. Archiving itself is not done through the API. An organization owner archives or restores a tag key, or a value on a key's list, from the tags page at https://claude.ai/admin-settings/tags. On that page the owner also switches a key between **Predefined values only** and **Any value**, makes a key required on newly created projects, and allows a key on chats and sessions or requires it on new ones. The Admin API can't create tag keys or projects either.

Archiving leaves existing assignments alone. A project tagged `team` = `Search` stays tagged that way after either the key or the value is archived, and the API goes on returning that tag. A request that repeats a value already on the project always succeeds and alters nothing, archived or not.

New assignments are where archiving takes effect:

| What is archived | Still possible | No longer possible |
| --- | --- | --- |
| Tag key | Removing its value from a project | Giving a project a new value for it, or adding values to its list |
| Value | Resending it to a project that has it | Setting it on a project that lacks it |

Switching a tag key to any value does not undo the archiving of values. The key holds on to its list, although the API doesn't return that list, and values archived on it remain refused. A script can therefore be refused a value without being able to see, through the API, the list that explains the refusal.